**Q: Going with RSA rather than AES for our Claude CMEK key in Azure. What flags change?**

Only the key type and size. In `az keyvault key create`, swap `--kty oct-HSM --size 256` for `--kty RSA-HSM --size 3072` if the vault is Premium and you want hardware protection, or for `--kty RSA --size 3072`, which is software-protected and works in any vault. The software-protected version looks like this:

```bash
az keyvault key create \
  --vault-name <your-vault-name> \
  --name <your-key-name> \
  --kty RSA --size 3072 \
  --ops wrapKey unwrapKey \
  --tags anthropic-org-<ORGANIZATION_UUID>=true
```

`<ORGANIZATION_UUID>` is your Anthropic organization ID in lowercase. For new customer-managed encryption keys (CMEK), Anthropic strongly recommends 256-bit AES, and moving an existing key to AES isn't currently supported.